**Q: I've got a molecule's structure written as a text string but no idea what it's called. Can Claude find it in ChEMBL without a name?**

Yes. The ChEMBL connector for Claude has a tool called `compound_search`, and it accepts three kinds of input: a molecule's name, its ChEMBL ID, or its chemical structure written as SMILES, a text notation for structures such as `CC(=O)Oc1ccccc1C(=O)O`. If your string is SMILES, you can give it to Claude directly. The results include molecular properties, synonyms, approval status and ATC classifications, so a structure search also shows you the names the molecule goes by and whether it is approved.